Email-based account linking in an authentication library is acceptable for Sign in with Claude (beta) only if the library obeys every account-linking rule of Step 5, where your back end creates or links the account. Those rules include how to compare an account's address with the ID token's `email` claim. First, lowercase the letters A to Z, and no other letters, in both addresses. Then require the full addresses to be identical, leaving dots and anything after a `+` in place.